**Who has access to this plugin?**

Answering that question with the Claude Enterprise Plugins API begins with ownership. For a plugin that a member keeps in a personal marketplace (`owner.type` is `user`), access is whatever the member granted in claude.ai, and nobody else manages those grants, which are called shares. For a plugin in one of the organization's marketplaces (`owner.type` is `organization`), access is defined by its installation settings, found at `GET /v1/organizations/plugins/{plugin_id}/installation_settings`.